**I'm auditing our context-shrinking code. Which patterns should I flag as breaking Claude's earlier thinking?**

Flag four. On models with preserved thinking, such as Claude Fable 5.1, the Claude API's prefix check compares thinking blocks with the conversation that produced them, and kept thinking fails it in these cases:

1. Turns you keep after a summary your own code wrote.
2. Turns Claude produced while your code was summarizing in the background.
3. Turns you keep by pausing after compaction at a token threshold.
4. Turns that follow a cut.

This applies wherever the check runs, with or without on-demand compaction (beta). For any flagged path, remove those turns' `thinking` and `redacted_thinking` blocks, or send `prefix_mismatch_behavior: "drop_block"` (beta header `thinking-binding-controls-2026-08-01`) on every request that includes them. Both options lose that thinking, and output tokens can increase.